**Destructive or large-scale changes made by a Skill**

When an Agent Skill changes many items at once, makes destructive changes, must satisfy complex validation rules or carries high stakes, an error is best caught before execution. The Skill can have Claude record its intended actions in a structured file and have a script check that file first. The file is a verifiable intermediate output, and the sequence of writing it, checking it and then acting on it is the plan-validate-execute pattern.